**Q: If a single workspace has its own retention setting, I'd expect the Compliance API's organization settings endpoint to pick that up. Does it?**

It does not. In the response from the Claude Compliance API's `GET /v1/compliance/organizations/{organization_id}/settings` endpoint, each setting that reports a compliance arrangement with Anthropic says whether that arrangement is in place at the organization level. A retention setting on an individual workspace is not reflected.

This applies to the arrangement settings as a group, including the API zero data retention setting reported for Claude Console organizations and the Claude Code zero data retention setting reported for Claude Enterprise organizations. Read their values as statements about the organization, and don't use them to work out a particular workspace's retention setting.